Six rounds into tuning a Claude-powered game-dialogue writer, a developer notices that the main Claude Code session is crowded with long transcripts pasted in from earlier runs. His workaround has been to restart the session and explain the project again.

The eval hill-climbing workflow avoids the buildup by delegating transcript reading. Whenever a round needs analysis, the outer session spawns one fresh analyzer subagent through the Claude Code Task tool. That subagent reads the previous round's train-split traces and returns a proposed change with a short rationale. Using a new subagent each round keeps the outer session from accumulating transcript content in its own context. History still reaches each new analyzer, because it is given the train rows of `trajectory/scores.tsv`, which show how each case has moved across every prior round.